**Is `StopReasonPauseTurn` Claude waiting for me to say something? I was going to reply "please continue".**

It isn't a request for input. In the Claude Go SDK, `anthropic.StopReasonPauseTurn` signals that a server-side tool (one the API executes, such as web search or code execution) reached its iteration limit. A manual tool loop resumes by re-sending the history with the paused assistant message appended and no new user message:

```go
messages = append(messages, resp.ToParam())

if resp.StopReason == anthropic.StopReasonPauseTurn {
    continue // the next request re-sends messages as is
}
```

Cap the number of consecutive resumes so this can't repeat forever. One more rule applies: once any response has a container, send that container's ID on every later request. The Go SDK's beta tool runner resumes a `pause_turn` by itself.